Of the two workflow runs in a furniture maker's assembly-manual session, only one came back to life after the developer raised the spending limit. The progress screen, which waits for a "running" signal from each, shows the second as stuck.

Claude Managed Agents (beta) distinguishes runs by what paused them. When a budget update is accepted, each run that the budget paused resumes and gets a `workflow_run.status_running` event. A run that a `user.interrupt` paused stays paused and receives no such event, even if the interrupt was sent while the session was at its budget.

The stuck run was interrupted earlier, so it needs two steps in order. The budget is changed or removed first, which the developer has done; a `user.message` is rejected with a 400 error while the session is at its cap. Then a `user.message` asks the agent to continue its runs.